**Choosing the `result` of a Managed Agents tool confirmation**

The `result` field of a `user.tool_confirmation` event holds the decision, `allow` or `deny`, on a paused tool call in Claude Managed Agents (beta `managed-agents-2026-04-01`). A paused call is one marked `"evaluated_permission": "ask"`. The decision should come from asking a person or from applying the application's own rule. For an unattended run the value to send is `deny`, and a client should never answer `allow` to every paused call.